During a code review at an events company, a team lead notices that a colleague's Zoom join code stamps every entry pass as created two hours ago. It looks like a clock bug, and she is about to ask for a fix.

The backdating is deliberate. The Meeting SDK authorization reference in the Zoom plugin, in Anthropic's knowledge-work-plugins repository, explains it. A Meeting SDK JWT (JSON Web Token) has an `iat` claim for the issued-at time and an `exp` claim for the expiration time. According to the reference, Zoom requires that `exp - iat >= 2 hours`. Setting `iat` 2 hours in the past satisfies that rule, so `exp` can fall only 10 seconds after generation and the token stays short-lived.

```javascript
const iat = Math.floor(Date.now() / 1000) - 7200; // 2 hours ago
const exp = Math.floor(Date.now() / 1000) + 10;   // 10 seconds from now
```

She can leave the subtraction of 7200 seconds in place.